**Trying a commerce agent from the console with the SDK in charge**

To send the Claude shopping agent one request from a terminal, run:

```bash
python shopping-agent/runtime-agent-sdk/main.py --once "a two-person tent under $250"
```

For the back-office side, this command starts a console that asks y/N before each staged change is approved:

```bash
python merchant-agent/runtime-agent-sdk/main.py
```

Both reuse the prompt, skills and tools defined once for each agent, hand the loop to the Claude Agent SDK, and perform no work after the turn ends. Anthropic's commerce-agents repository lists this as its Agent SDK way of running an agent.